**`stop_reason: "refusal"`: look for a `compaction` block, then restart**

`stop_reason: "refusal"` on a Claude API message thread (beta header `message-threads-2026-08-12`) normally means you shouldn't send another continue request. The refused turn might already be stored, and continue requests have no way to delete it. Open a new thread with a create request in which the turn that caused the refusal is omitted or reworded. One case differs: if the response includes a `compaction` block, the refusal concerned the summary and the API stored nothing, so this rule doesn't apply.